A podcast network's show-notes plugin is pure Markdown, and its skills look clean, yet the version comes back `privileged`. The culprit turns out to be a style reference file with tools pre-approved in its frontmatter.

The Plugins API for Claude Enterprise computes `reach`, a summary of how far a version extends, and Markdown can raise a non-`remote` version to `privileged` in two ways.

First, `allowed-tools` frontmatter counts in any Markdown file, whether skill, command or neither. It is exempt only when empty or when it lists nothing beyond `AskUserQuestion`, `TodoWrite` and `ToolSearch`.

Second, shell-command syntax below a skill's or command's frontmatter counts, as does text that an argument or a plugin option can turn into such a command. Claude Code can run that command before it sends the text to Claude. It runs where the member's session runs, which can be the member's own computer.